The owner of a small print shop types "who owes me money?" one evening, having linked her mailbox but no accounting system. She wants an answer, not a shopping list. Anthropic's small-business plugin for Claude includes a router, the part that reads a plain-English request and picks the right skill. The router prefers whatever is connected, as its Step 5 rules already say. The plugin's connector neutrality rule (`shared/connector-neutrality.md`) adds one condition for the empty case: when nothing in a category is connected, the router names the category and the fallback, not a vendor to go and buy. For the print shop, that means naming the accounting ledger category and the fallback rather than suggesting she purchase MYOB, NetSuite, QuickBooks, Xero or Zoho Books. The rule treats connectors in the same category as peers, and the plugin never chooses one for the owner.